`bedrock-mantle` is the Amazon Bedrock endpoint that serves Claude through the Messages API, under the name Claude in Amazon Bedrock. Its URL follows this pattern, where `{region}` is an AWS region such as `us-east-1`:

```
https://bedrock-mantle.{region}.api.aws/anthropic/v1/messages
```

The endpoint takes the same request body shape as the Claude API and streams with standard SSE (server-sent events). The `model` field holds an ID such as `anthropic.claude-opus-5-5`.